**Decision guide: picking a diagnostic skill in Meta Ads Skills by PaidSync.ai**

Four skills in the Meta Ads Skills by PaidSync.ai plugin, available on the Claude marketplace, examine Facebook and Instagram advertising that is already set up. The right one depends on the question being asked. The descriptions below follow PaidSync.ai's listing.

**If you want a view of the whole account,** use `meta-account-audit`. This skill audits a Meta ad account end to end. Among the things it examines are whether each ad set can exit learning on its optimisation event, the attribution settings, the campaign structure and the budget split.

**If you suspect your ad sets are chasing the same people,** use `meta-audience-overlap`. For every active ad set it compares locations, ages, custom and lookalike audiences, exclusions and interests, and it flags the pairs that compete in the same auction.

**If particular ads seem to be wearing out,** use `meta-creative-fatigue`. It sets each ad's first half against its second half on four measures: CPM (cost per thousand impressions), link click rate, frequency and cost per result. It adds Meta's own fatigue flag and ad rankings to that comparison.

**If you doubt that events are being tracked properly,** use `meta-pixel-capi-check`. It inspects a Meta pixel and Conversions API setup, asking whether each key event is received and looking at browser counts against server counts, deduplication keys, event match quality and Meta's own fixes.

The four differ in scope: the account, pairs of ad sets, individual ads and the tracking setup.